**When `allowed_domains` is useful**

`allowed_domains`, the field that limits Claude's built-in web search tool to specific domains, is particularly useful when reliable, authoritative sources are wanted. Medical or exercise advice is a typical case. Restricting the search to a domain like PubMed's (nih.gov) gives evidence-based information and keeps random blog content out. A Python schema for the Claude API:

```python
web_search_schema = {
    "type": "web_search_20250305",
    "name": "web_search",
    "max_uses": 5,
    "allowed_domains": ["nih.gov"]
}
```